Some keys have no effect when a bootstrap server returns them to Claude Desktop on a third-party (3P) deployment, yet work when written into an MDM profile or the local configuration file. These keys carry the label "MDM only". Despite its wording, the label normally allows the local file. The exception is a key whose description uses the phrase "MDM profile only", which leaves the MDM profile as the single place to set it.